**Q: After adding the recommended security policy to my Claude eval page, `<img src="shots/case7.png">` stopped showing. Should I loosen it?**

Leave the policy alone and inline the image as a `data:` URI. A custom eval or hillclimb page carries this meta tag:

```html
<meta http-equiv="Content-Security-Policy" content="default-src 'none'; script-src 'unsafe-inline'; style-src 'unsafe-inline'; img-src data:">
```

`img-src data:` permits only inlined images. The page must load nothing from the network, which means no CDN scripts, fonts or images, and the policy ensures that embedded content can't load anything from the network either. Built this way, the page opens straight from `file://` and the eval data stays on the machine. Inline only the artifact that the grade depends on, and keep large artifacts as links.